**Retrying after Claude fails to reach a newly added site**

Claude may be unable to reach a site in a chat because a Claude Science plugin update added it and it hasn't been allowed yet. Look beneath the reply: if there is a card, its **Review** option lets you go on to allow the sites, though only someone with Owner access can do this on a Team or Enterprise plan. Give it a minute after allowing them before you select **Try again**.